Before approving a plan to embed Zoom meetings in a workshop platform, product manager Leila has a checklist from her facilitators. They want small-group rooms, captions, recordings and a way for attendees to signal that they have a question. She needs to know whether the embedded version covers these.

The embedded version is Zoom Meeting SDK Web Component View, which places the meeting inside a container on a web page. The Component View skill in the partner-built Zoom plugin for Claude (anthropics/knowledge-work-plugins) marks twelve features as supported: Audio/Video, Screen Share, Chat, Virtual Background, Breakout Rooms, Cloud Recording, Closed Captions, Live Transcription, Waiting Room, Gallery View, Reactions and Raise Hand.

Leila's four items map to Breakout Rooms, Closed Captions, Cloud Recording and Raise Hand, all on that list. The skill also cautions that some features from Client View, the full-page alternative, may not be available in Component View.